One complete file per task, with nothing added and nothing trimmed, is the delivery rule for the research and modeling stages of an equity research initiation report in Anthropic's financial-services GitHub repository. Company Research (Task 1) ends with `[Company]_Research_Document_[Date].md`, and Financial Modeling (Task 2) ends with `[Company]_Financial_Model_[Date].xlsx`. Completion summaries and other extra documents are ruled out, as are simplified or abbreviated versions and skipped sections or tabs. These instructions to Claude come from the initiating-coverage skill.